**Troubleshooting: 403 and 404 responses on Claude Models on Google Cloud (Anthropic managed)**

These entries cover the Anthropic-operated Claude API at `claude.googleapis.com`, which uses Google credentials and Google Cloud IAM. They do not cover Vertex AI.

**Symptom: every request returns 403.**
Google itself may be refusing the call. Confirm that `claude.googleapis.com` is enabled on the project, then confirm that the caller holds either `roles/claude.user` or `roles/claude.admin`. Be sure to inspect the right identity. The SDK clients (in beta) take their token from Application Default Credentials, so the caller is whoever signed in with `gcloud auth application-default login` locally, the attached service account on Google Cloud, or the identity in the key file named by `GOOGLE_APPLICATION_CREDENTIALS`. If service account impersonation or Google's Workload Identity Federation is configured, it flows through the same mechanism.

**Symptom: model calls succeed, but paths under `/v1/organizations/` return 403.**
Those are organization-level routes, and `roles/claude.user` is not enough for them. They need `roles/claude.admin`. Keep in mind also that most of the Admin API is not offered on this platform, so the admin role does not unlock all of it.

**Symptom: a developer cannot open the Claude Console.**
Among the predefined roles, `roles/claude.admin` alone opens it, and the way in is through the Google Cloud console. A developer who only needs the workspace ID can ask someone who has Console access.

**Symptom: 404 `not_found_error` naming a model.**
The organization has no access to that model. Pick another model.